# Upgrade briefing: four agent view changes for a macOS team on an older Claude Code

This briefing is for developers who run Claude Code background sessions on macOS and manage them through agent view, the research-preview screen started by `claude agents`. The changes appear from oldest to newest.

| Release | Area | What it changed |
| - | - | - |
| v2.1.274 | Deleting sessions | A clean checked-out submodule stopped blocking the offer to delete again |
| v2.1.287 | Finding sessions | The `n:<text>` filter was added |
| v2.1.295 | Folder access | Restarted session hosts shared one app folder |
| v2.1.323 | Input | `Ctrl+Y` restored cleared text in agent view's input |

The v2.1.274 change concerns deletes refused because git or a `WorktreeRemove` hook failed to remove the session's worktree. Any submodule checkout used to block the offer to delete again and remove the directory regardless, with a message about a nested repository. After the change, a submodule that Claude Code verified to have no uncommitted changes to tracked files was no obstacle. Uncommitted work in a submodule is treated as uncommitted changes, and the message identifies the submodule.

The `n:<text>` filter matches a session's name or its first prompt. With any filter active, collapsed groups expand to reveal matches and the first one is selected, ready for `Enter`.

The v2.1.295 change applies to the native installer on macOS. Background sessions restarting together after an update began running their host processes from `~/.local/share/claude/ClaudeCode.app`. Earlier they could run from the binary's own path, which macOS can treat as a separate entry, so folder-access prompts could reappear after updating.